Monday's pipeline meeting is close, and Noor, a principal at a growth fund, needs fresh targets that fit her thesis, a single-sheet summary of one promising business, and a draft paper for the committee on a live deal. Normally she rebuilds each from an old document.

Anthropic's financial services plugins for Cowork include a Skill for each job. Skills are capabilities she can invoke during a session by typing `/`:

```
/source [criteria]
/one-pager [company]
/ic-memo [project name]
```

`/source` sources deals based on the criteria she gives. `/one-pager` creates a one-page company profile. `/ic-memo` drafts an investment committee memo and takes a project name. These are available after the plugins are installed, with the financial analysis core going in first. AI-generated financial analysis should always be reviewed by a qualified professional before being used in decision-making.